**I ran prompt A once, then prompt B once, and B was faster on the Claude API. Settled?**

Not yet, because latency shifts with service conditions and may not replicate between runs. Anthropic's latency optimization cookbook uses a Python function, `compare()`, that repeats each variant (3 times by default), alternates between them so that a change in load reaches every variant, and reports the median of each number:

```python
def compare(variants, repeats=3):
    runs = {label: [] for label in variants}
    for _ in range(repeats):
        for label, run in variants.items():
            runs[label].append(run())
    return {
        label: {k: statistics.median(r[k] for r in got) for k in got[0]}
        for label, got in runs.items()
    }
```

`variants` maps a label to a function that takes no arguments and returns a dict of numbers, such as seconds and token counts. With two variants the order is A, B, A, B, A, B.